**`claude` isn't found in the terminal after installing the VS Code extension**

A working chat panel in VS Code doesn't mean the terminal will recognize `claude`. The Claude Code extension's copy serves the chat panel and puts no such command in your shell, and this holds for VS Code's own terminal as well as external ones. The fix is to install the standalone Claude Code CLI. Should the command remain missing afterward, check your PATH.